**The thinking-token-count and cache diagnostics betas**

The thinking-token-count beta provides estimated token counts in thinking block deltas when a response is streamed. The Anthropic TypeScript SDK added support for it in version 0.98.0 on 2026-05-21. Cache diagnostics is a separate feature that entered the SDK as a beta in version 0.96.0 on 2026-05-13 and was reported as generally available in version 0.129.0 on 2026-09-28.